**Walk me through a request, please. Someone in Slack asks about an invoice, and our Claude Tag Bundle has a credential for `billing.example.com`. Who touches the secret?**

Claude Tag does. In a channel where the Bundle is attached, Claude runs a command such as `curl` against `billing.example.com` over HTTPS. Claude Tag allows that request and adds authentication to it: either the stored secret or an access token that Claude Tag obtains using the secret. Claude isn't given the secret, and responses from the Claude Tag API (beta, Claude Enterprise organizations only) don't hold it either.

One leak path remains. Claude reads whatever the billing service sends back, so if a response repeats the secret, Claude sees it there.